**Why an API outage does not delete CMA sandboxes**

When the API is down, the environment key is rejected, a proxy returns its own 404 page, or the organization lacks the beta and receives a different 404, a CMA session's claim on Kubernetes stays in place. Deletion under this rule needs clear evidence that the session is over: the API reports it `terminated`, or answers 404 `not_found_error` with `Session not found: <id>`. In those two cases the claim is removed along with its pod, even a running one. The periodic check applying this rule is the sweep of `cma-dispatcher`, the process that provisions a sandbox pod per session.